**I'd like a status line like "Using tool: X" in my terminal app. What can I read off a tool event from a Claude Managed Agents stream with the Java SDK?**

Once `event.isAgentToolUse()` is true, unwrap the event with `event.asAgentToolUse()`. Three accessors cover the usual needs. `name()` tells you which tool is running, which suits your status line. `id()` is the value to pass as `toolUseId` when you confirm the call. `evaluatedPermission()` reveals whether the call is paused for your decision, which is the case when it equals an `Optional` of `ASK`.

```java
if (event.isAgentToolUse()) {
    var call = event.asAgentToolUse();
    System.out.println("\n[Using tool: " + call.name() + "]");
    if (call.evaluatedPermission().equals(Optional.of(BetaManagedAgentsAgentEvaluatedPermission.ASK))) {
        System.out.println("Needs a decision: " + call.id());
    }
}
```